`.claude/settings.local.json`, where Claude Code saves your standing permission approvals, lives at the repository root when you start Claude Code in a subdirectory of a git repository. Claude Code reads and writes it there and applies approvals across the whole repository. A worktree uses the file at the main checkout's root. The file stays alongside `.claude/settings.json` instead in four cases: outside a git repository, when the repository root is your home directory, on Windows, or when your user doesn't own the repository root or its `.git` or `.claude` entry.